In his first week at a grocery chain, a data analyst is asked why a sales dashboard looks wrong. He has no idea which tables feed it, and the colleagues who built the pipeline are busy.

New data scientists on Anthropic's Infrastructure team handled onboarding with Claude Code, Anthropic's agentic coding tool, according to the July 24, 2025 article "How Anthropic teams use Claude Code". They fed it their entire codebase in order to get productive quickly. Claude read the codebase's CLAUDE.md files and identified the relevant ones. It explained the dependencies in the data pipelines and showed which upstream sources fed into the dashboards.

That last step matches the analyst's question, since it traces a dashboard back to its inputs. Anthropic reported that for these new hires the practice replaced traditional data catalog tools.